**Can I just use the Verification Portal to link all of our AWS accounts for Bedrock user profiles?**

That depends on what you want for each account. For Claude user profiles on Amazon Bedrock, each AWS account that sends user profile IDs is linked to the organization that creates the profiles, and there are two routes:

* If you want Enterprise Frontier Safeguards or zero data retention (ZDR) for the account, always start its link from AWS. Your Anthropic account team can tell you how.
* For any other account, link it from the Verification Portal.

Then tell your account team which accounts you linked. Sort your accounts into these two groups before starting, because you can't unlink an account yourself.